`APIError` here is a Pydantic class that the developer writes to describe a single error inside an API response body that Claude generates with structured outputs, the Claude API feature for JSON that follows a schema. It has two string fields, `code` and `detail`. The top-level `APIResponse` model refers to it through `errors: list[APIError] | None = None`, which makes the field optional with a default of `None`.

```python
from pydantic import BaseModel


class APIError(BaseModel):
    code: str
    detail: str


class APIResponse(BaseModel):
    status: str
    errors: list[APIError] | None = None
```